**Q: What does the Zoom Meeting SDK recording listener tell me about cloud recording requests and running out of cloud space?**

`IMeetingRecordingCtrlEvent`, the recording event interface, has a callback for each of those cases, as shown in the Windows local recording guide of the Zoom plugin for Claude. Cloud recording here means a recording saved to Zoom's cloud storage instead of the local disk.

- `onRequestCloudRecordingResponse(RequestStartCloudRecordingStatus status)` delivers the response to a cloud recording permission request.
- `onStartCloudRecordingRequested(IRequestStartCloudRecordingHandler* handler)` is called when the host receives a cloud recording request.
- `onCloudRecordingStorageFull(time_t gracePeriodDate)` is the warning that cloud storage is full.

In the guide's example listener, each of the three only prints a message. The storage callback writes "Cloud recording storage full!" to `std::cerr`.